Suppose you attach your key to a busy workspace on Claude Platform or Claude Platform on AWS, and an hour later new data is written there. That data might still fall under Anthropic's key, because your key may not have taken effect yet. The delay can last as long as a day for a workspace with prior use. It is the activation gap to plan for with customer-managed encryption keys (CMEK).